An animal shelter's volunteer coordinator, Aisha, needs a new screen for tracking foster placements. She suspects someone already built something similar in the shelter's Retool workspace, so she wants to check what exists before making anything new.

The Retool plugin for Claude has three app tools, and they match both parts of her task. By their names, `retool_list_apps` lists the apps and `retool_get_app` gets one particular app, which covers looking at what is already there. The third, `retool_generate_react_app`, is named for generating a React app, which covers starting fresh.

Building apps is the first thing that the plugin's tagline in the Claude marketplace mentions: "Build production apps and manage Retool with AI agents." Aisha can add the plugin from claude.com/marketplace/plugins/retool, where the listing says it connects Claude directly to a Retool workspace.